**Q: Upgraded the TypeScript Agent SDK and now `attribution.commit` fails type-checking on returned settings. Why?**

Version 0.3.281 of the Claude Agent SDK for TypeScript changed the `attribution` field of the `Settings` type to `boolean | {...}`. A boolean has no `commit` property, so code that reads `attribution.commit` from returned settings needs a type narrow first. With `settings` as your returned `Settings` value:

```ts
const attribution = settings.attribution;
if (attribution && typeof attribution === 'object') {
  console.log(attribution.commit);
}
```

The check rules out the boolean case, which lets TypeScript accept the property access.